**Can a team outside Claude Enterprise use the Claude Tag API?**

*Q: We're a small team and want to script how Claude behaves in our Slack. Can any Anthropic account call the Claude Tag API?*

No. The Claude Tag API, which manages Claude's settings in Slack channels and workspaces, is available to Claude Enterprise organizations only. It is also a beta feature, and its beta header is `experimental-claude-tag-2026-10-21`.

Going through Terraform doesn't change the eligibility rule. The `anthropic_beta_claude_tag_*` resources in Anthropic's Terraform provider call the same Claude Tag API, so they also need a Claude Enterprise organization. If your organization isn't on Claude Enterprise, neither route is open to you.